Error statuses from `POST /v1/user_profiles/{id}`, when you use it to mark one of your customers as eligible for zero data retention (ZDR) on Claude, point to distinct causes:

- `400` can mean that the `elst_` eligibility list version ID isn't published or has been retired, or that your organization has no access to the list.
- `403` means that the credential lacks the needed role, or that your organization can't mark customers. In the second case, check that the Platform Zero Data Retention terms were accepted and that the credential belongs to the organization serving those customers.
- `503` means that Anthropic couldn't check your access. Try again.